Claude Platform's Admin API serves organization management, and members, invites and keys are among the things it manages. You can work with it through the SDKs or through the CLI. How to authenticate is explained in the Admin API guide at `https://platform.claude.com/docs/en/manage-claude/admin-api.md`, which also covers SDK and CLI usage and the management of those three resources.